Priya wrote most of her scheduling app herself, but her calendar now fills with calls from industry analysts and bankers, and she wonders whether she has drifted from her real job. Anthropic's guide "The Founder's Playbook: Building an AI-Native Startup" treats this change as the mark of the Scale stage, which follows the Idea, MVP and Launch stages. In it, the founder's role re-centers from builder to public-facing executive. The product stays central, but the founder's day-to-day work becomes increasingly about the company itself. The guide says the founder's attention must expand to new activities like analyst briefings and IPO roadshows. It pairs that with a second demand: while taking on this outward-facing work, Priya should strive to maintain the lean, AI-centered structural advantage of her startup.